A nightly job at a fitness-coaching app fetches flagged conversations in a tight loop on Claude Platform on AWS. Partway through, responses start arriving as 429, with an occasional 503, and the developer has been treating those items as permanently failed.

In the Safety Cases API, a request that returns 429 or 503 should be retried later. The job should therefore set those items aside and come back to them after a wait.

A second rule applies on Claude Platform on AWS and on Claude Models on Google Cloud (Anthropic managed): message reads, meaning requests to read a flagged message, have a rate limit, and you need to keep them within it. Since the fitness app's loop is made of message reads on AWS, the developer should pace it to stay under that limit as well as adding the later retry.